Signaling specific to an application, coordinating a session transfer or a waiting room, sharing real-time collaboration data and passing custom control messages all require participants to send each other data of their own design. In the Zoom Video SDK, the feature for this is the command channel. According to the Web example in the Zoom plugin of Anthropic's knowledge-work-plugins repository, it carries data only within a single session and cannot reach participants in another one.